Library patrons ask a Claude-powered assistant about holds and due dates, and Claude looks them up through the library's own tool server. When an answer is slow, the developer matches timestamps across two logs to guess which lookup caused the delay.

The tool server is an MCP server, and API tracing now follows traffic to it. On December 15, 2026, API tracing began covering the requests and notifications that the Claude API sends to MCP servers, such as `initialize`, `tools/list`, and `tools/call`. Each one has an MCP client span, on the Messages API and in Managed Agents sessions.

The `traceparent` value that the MCP server receives references that span. When the library's server uses the incoming `traceparent` for its own tracing, a slow catalog lookup can be tied to the specific `tools/call` span without comparing timestamps.